An IT administrator, Graham, rolls out a script through managed settings that records each action Claude finishes in Claude Code. He assumed it would only ever see successful results, until one run handed it an error message and the script crashed.

His script is a `PostToolUse` hook, which runs immediately after a tool completes successfully and matches on tool name, with the same values as `PreToolUse`. Hooks from managed settings have an exception: in the main conversation, those `PostToolUse` hooks also run after some failed calls.

Graham needs to write the script to handle both outcomes. The input includes `tool_input`, the arguments sent to the tool, and `tool_response`, the result it returned. For a failed call, `tool_response` is the error text as a string, so the script should allow for that before reading fields from it.